`marketplace_app:write:admin` is the Zoom classic OAuth scope described as "View and Manage marketplace app information for the account". The Zoom plugin in anthropics/knowledge-work-plugins lists eight APIs under it. Three handle the app itself: creating apps, deleting an app and updating an app by manifest. The other five enable or disable user app subscription, update the app pre-approval setting, add app allow requests for users, update an app's request status, and generate a Zoom App Deeplink.